An install figure of 417,801 appeared on the Claude marketplace listing of a plugin that fetches current, version-specific documentation and code examples from source repositories for use in prompts. The plugin credited with that number was Context7, which supplies the Context7 MCP server from Upstash.